**Questions and answers: permissions and available tools in the ServiceNow connector for Claude**

*What is the connector for?*
Its purpose, as given in its Claude marketplace listing, is to trigger, automate and orchestrate enterprise workflows. A user reaches ServiceNow from inside Claude, and ServiceNow Action Fabric is the means by which that connection is made.

*Which departments does it cover?*
The listing names IT, HR, Customer Service, Security and Risk, followed by "and more." It describes what the connector runs in these areas as governed cross-departmental workflows and actions.

*Do a user's ServiceNow permissions still apply when working through Claude?*
They do, by the listing's account. Its wording is that workflows and actions run "all while respecting your existing ServiceNow permissions and security controls."

*What decides which tools a user has?*
One case is spelled out. If the organization's ServiceNow admin provisioned the connector for that organization, the tools available to its users reflect the admin's configuration.

*How do these two statements differ?*
The statement about permissions and security controls accompanies the general description of running workflows and actions. The statement about available tools carries a condition: it applies when a ServiceNow admin was the one who provisioned the connector for the organization.